A supervising principal opens a drafted write-up of a client's portfolio changes and finds several lines unfinished and the signature area blank. Both are intended under the portfolio-rebalance-review skill in Claude for Financial Advisors. In its rebalance rationale memo, three items are the advisor's own reasons: why each change serves the client's interest, why the benefits outweigh the costs, and the alternatives weighed (§3–§5 of the memo template). Claude writes them only as the advisor gave them in the conversation and otherwise marks them "— advisor to complete". The Approval table stays empty, with no name or date filled in, and the memo is never described as approved. The skill explains that nothing in the review establishes who approved a change, and that the advisor and any reviewer the firm requires sign for themselves.